**Adding a remark after a desktop action**

To tell Claude something extra once a click or keystroke has finished, return one line of text from the tool method in your driver, the class that operates the desktop. The computer toolset in the Claude Python and TypeScript SDKs (beta) puts that line in its own text block, behind a short confirmation such as `Clicked.` Returning nothing is also valid, and then Claude has only the confirmation. This rule covers every computer tool except three, `screenshot`, `zoom` and `cursor_position`, which return typed results instead.